**Model-scoped caches**

Model-scoped caching means that a Claude API prompt cache entry belongs to the model that wrote it. Switching models therefore rebuilds the tools, system and messages caches, and it has no cache-preserving form of the kind that tool, system prompt and effort changes have on supported models. The recommended agent design keeps the main loop on a single model and spawns a subagent whenever a sub-task suits a cheaper one.